A maker who wants a hardware device to show permission prompts or recent messages from Claude Cowork or Claude Code can connect it over Bluetooth Low Energy (BLE). The connection comes from a BLE API in Claude for macOS and Windows. Two limits apply: the API is available only when the desktop app is in developer mode, and Anthropic aims it at makers and developers without treating it as an officially supported product feature.